**To cache as much as possible, shouldn't the marker go at the very bottom of my Claude request, on whatever the user just typed?**

Not when each request pairs the same static content with arbitrary new user input. In Claude API prompt caching, a write occurs only at the block carrying `cache_control`. Marking a block that differs every time, such as a timestamp or the incoming message, writes a fresh entry per request and never hits.

Mark the last block that is identical across requests (Python SDK arguments):

```python
system=[
    {
        "type": "text",
        "text": style_guide,
        "cache_control": {"type": "ephemeral"},
    }
],
messages=[{"role": "user", "content": draft_to_review}],
```

Here `style_guide` never changes, so later requests read the same entry while `draft_to_review` varies freely. One breakpoint at the end of the static content is enough in most cases.